**Getting your computer back to normal API work**

Once you've read the flagged messages for a Safety Case on Claude Platform, your computer still has `flagged-messages` as its active CLI profile, and that profile's token fails on every other kind of request. Undo the sign-in you made for the beta Safety Cases API. Someone with an earlier profile runs `ant auth logout --profile flagged-messages` and returns to that earlier profile. Someone who has no other profile runs `ant auth logout --all` in its place.